Super Teacher, an AI tutoring platform for elementary schools, uses Claude in two distinct ways, according to Anthropic's case study. In software development, Claude generates initial code for educational games and interactive components, and human engineers review that code before deployment. In content creation, Claude provides first drafts of lessons, which experienced teachers then transform into engaging learning experiences. In both workflows Claude's output is a starting point that a person works on next.